**Decision guide: is a firm the intended audience for the PE Partner program?**

The PE Partner program is Anthropic's partnership offering for private equity (PE) firms. Three questions, drawn from Anthropic's own description of the program, show whether an organization matches the audience that Anthropic invites.

1. **Is the organization a private equity firm?** The partners in this program are private equity firms, meaning investors that hold a portfolio of companies. Anthropic addresses the invitation to the firm, and the companies in the firm's portfolio are the ones meant to adopt Claude.

2. **Is the firm actively investing in AI-powered value creation?** Anthropic phrases this condition in the present tense: "If your firm is actively investing in AI-powered value creation." It describes investment that is under way.

3. **Does the firm want to bring Claude to its portfolio companies?** The second condition in the invitation is that "you want to empower your portfolio companies with Claude." This matches the reason the partnership exists, which Anthropic states as driving Claude adoption and success across a partner firm's portfolio.

A firm that answers yes to all three questions fits the profile. Anthropic says of such firms, "we'd love to hear from you," and the place to make contact is the contact-sales page at claude.com/contact-sales/pe-partner.